**Finding when a User joined an RBAC Group, and who the User is**

Three details about a group membership can be read, but not set, through the public-beta Anthropic Terraform provider. The moment the User was added to the RBAC (role-based access control) Group comes back as an RFC 3339 timestamp in `created_at`. The member's email address appears in `email`, while the User's ID is held in `id`. Each one is a String, and they make up the read-only attributes of the `anthropic_beta_rbac_group_member` resource.